**Reading our organization's rate limits from code**

*I'm building an internal capacity dashboard and would love to pull our org-wide Claude rate limits instead of copying numbers over by hand. Ideally I could narrow it to one model. Possible?*

The Admin API, Claude Platform's organization management API, reports organization rate limits at `GET /v1/organizations/rate_limits`. In the Python SDK the call is `client.beta.organization.rate_limits.list(model=..., group_type=...)`, so `model` is the argument for your per-model view, and `group_type` is available as well.

```python
def org_limits(client, model):
    return list(client.beta.organization.rate_limits.list(model=model))
```

The `ant` CLI version is `ant beta:organization:rate-limits list`, with a hyphen in `rate-limits`. This list supports pagination, so don't assume one response holds everything; the Python iterator fetches more pages on its own. On API version `2026-10-21`, read `group.type` in the response, since the `group_type` field is gone there while the query parameter is unchanged.